A graduate student hunting for an uncommon immune cell subtype in her single-cell RNA-seq data worries that cleanup will throw away the few genes that mark it. She has already removed poor-quality cells and now has to decide which genes to drop.

The scverse QC guidelines in the single-cell-rna-qc skill, part of Anthropic's bio-research plugin in the knowledge-work-plugins repository, recommend doing gene filtering after cell filtering and removing genes detected in fewer than 20 cells. The number 20 was chosen to balance noise reduction against information retention. The guidelines also state the trade-off: very rare markers may be lost at that cutoff. For work on rare populations they suggest lowering it to 10 cells. Her project fits that case, so she keeps every gene seen in at least 10 cells.